Not every job sent to Claude needs its text displayed as it is generated. A developer with a large volume of requests and no need for real-time answers can have them processed asynchronously rather than streaming each Messages API response. Two conditions point to this choice: high request volume and no real-time requirement. The Claude Platform feature matching both is batch processing.